**When hallucinations are most likely**

Hallucinations, the errors in which an AI assistant such as Claude makes something up, are most likely in a few types of situations:

- The user asks for specific facts, statistics or citations.
- The topic is obscure, niche or very recent.
- The question is about real but not widely known people or places.
- The user needs exact details like dates, names or numbers.

Anthropic lists these situations to help people spot hallucinations when they happen.